**Why a valid issuer isn't enough for a Claude Tag gateway**

Anthropic issues Claude Tag tokens for every organization from one issuer, so verifying the issuer doesn't show that a token is yours. The gateway you run between Claude and your internal systems has to test ownership itself. At minimum, refuse tokens whose `sub` lacks your **Subject prefix** (`wimse://identity.anthropic.com/org/<your organization ID>/agent/`), or pin `iss` together with `tenant`, the claim carrying your organization ID. Where practical, go further and admit only the listed full subjects of your own agents, Claude's per-channel Slack identities. This required test is the subject check.